The BambooHR connection to Claude has additional abilities for one group of customers: those hiring through BambooHR's employer of record offering. According to the Claude marketplace listing, these customers can also see global workers, outstanding onboarding steps, and which countries they can hire in. The listing ties these three abilities specifically to customers who use that offering.